**About the scope `org:billing_attribution`**

`org:billing_attribution` is deprecated. Some Linked billing OAuth apps (Claude Platform, beta) also list it on their **Permissions** tab in the Claude Console. If yours does, know that removing it can't be undone. Take care not to confuse it with `billing:attribution`, the similarly named scope that lets an app bill its customers and that a correctly configured app shows turned on under **Billing**.